**Q: How should the front-page bullets and the little financial table look in an initiating-coverage report?**

Task 5 (Report Assembly) of the initiating-coverage skill, in the equity-research plugin of anthropics/financial-services, asks for 3-4 investment bullets on page 1. Each one uses the ■ character, has a bold topic header plus 3-5 sentences, and leads with key numbers. The skill's example bullet, about a company called Acme Health, begins:

```
■ **Vertical SaaS leadership and regulatory moat should enable $50bn+ TAM by 2030.**
```

The page 1 financial summary table covers 2-3 historical years and 2-3 projected years. Years are marked "A" for actual and "E" for estimate.